Marisol runs a landscaping company and has spent years setting up her customer database the way she likes it. Before letting an AI assistant near it, she wants a list of exactly what it will read and change.

That list exists for the `crm-autopilot` skill, part of Anthropic's Small Business plugin in the GitHub repository anthropics/knowledge-work-plugins. Its reference file, `small-business/skills/crm-autopilot/reference/hubspot-fields.md`, names the HubSpot objects, properties and activity types that the skill reads from and writes to. It has tables for contact fields, deal fields and activities, followed by rules for linking records together.

The file also sets the boundary: only the fields it lists are in scope for the skill, and everything else in HubSpot is untouched. Marisol can check any property she cares about against those tables. If the property isn't listed, the skill leaves it alone.